On his first morning, a records clerk signed in to Claude for Government without trouble and could see the portal, yet he could not send Claude a single message. He assumed that his login was broken and signed out and in several times.

The cause is visible on the **Account** tab, where his **Seat tier** reads "No seat assigned." A seat tier sets how much Claude usage a person gets and which models are allowed. Someone without one can sign in and view the portal but cannot send any messages, and the **Usage** tab shows "No seat tier assigned" where the allowance would normally be. The clerk's fix is to ask his organization's owner to assign him a seat.